Judging whether a figure is good, or whether a test result is real, has a dedicated skill in the SuperMe plugin from the Claude marketplace. Informal wording still qualifies, so "is this A/B result real", "what retention should we aim for" and "is 40% retention good for B2B" are all questions it is meant to cover. That skill is called `evaluate-metrics`.